A freelance bookkeeper handles paperwork for a bakery and needs to tell three pending DocuSign agreements apart: one for an oven lease, one for a flour supplier, one for a delivery van. She wonders what details come back when Claude lists them.

The DocuSign reference file in the contract-review skill of Anthropic's Small Business plugin, docusign-fetch.md, spells this out. The DocuSign MCP tool `getEnvelopes` returns a list of envelopes, and each one carries five fields: `envelopeId`, `emailSubject`, `createdDateTime`, `status` and `recipients`.

For the bookkeeper, `emailSubject`, `createdDateTime` and `recipients` are the fields that can separate the oven lease from the van agreement. The `envelopeId` matters for the next step, since the skill passes it to a second tool, `getEnvelope`, to get the full details of the chosen envelope.